**Decision guide: Zoom Events scopes for ticket types and registration**

This guide matches registration tasks in Zoom Events to OAuth scopes, as listed in the granular scopes reference of the partner-built Zoom plugin for Claude (Anthropic's knowledge-work-plugins GitHub repository). Each scope named is also listed with `:admin` appended.

**If the app manages ticket types,** pick by operation. Use `zoom_events:write:ticket_type` to create an event ticket type, `zoom_events:update:ticket_type` to update it, `zoom_events:delete:ticket_type` to delete it, and `zoom_events:read:list_ticket_types` to list them.

**If it works with registration questions,** the owner of the questions does not change the scope. Questions for an event and questions for a ticket type are both listed with `zoom_events:read:list_registration_questions`, and both are updated with `zoom_events:update:registraion_question`. The plugin's reference writes that update scope with "registraion".

**If it needs to list who registered or attended,** the Registrants group has two endpoints. Registrants are listed with `zoom_events:read:list_registrants`, and session attendees with `zoom_events:read:list_session_attendees`.

**If it needs a registration report,** choose between events and video on-demand (VOD). The event registrations report uses `zoom_events:read:event_registration`, and the VOD channel registration report uses `zoom_events:read:vod_registrations`.

**If it needs an attendance report,** choose the level. For the event attendance (Live or Lobby) report the scope is `zoom_events:read:event_attendance`, and for the session attendance report it is `zoom_events:read:session_attendance`.